**Moving off the OpenAI SDK to cache prompts**

Once a prototype built on an official OpenAI SDK needs its prompts to Claude cached, the integration has to change. Requests of that kind pass through the OpenAI SDK compatibility layer, which exists primarily for testing and comparing models and has no caching support. Switching to the native Claude API is what makes prompt caching usable.